**`injection_location` accepts exactly one value**

`injection_location` is mandatory on every environment variable credential that you create on a self-hosted Claude Managed Agents server. In JSON it must be:

```json
{"header": true}
```

Omitting the field or sending something else breaks a server rule and earns a `400` error that names the field. The rule matches the behavior of the egress gateway, the proxy that replaces a sandbox's placeholder with the real secret: it writes into request headers and never into a URL or a body.